Six months after an AI tool went live, a lab manager notices that his researchers rarely open it. They tell him it is one more thing to do on top of their usual routine.

Anthropic's Enterprise AI Transformation Guide for Life Sciences describes this pattern. It argues that technology alone cannot drive adoption in science, because people and scientific workflows have to evolve alongside it. Organizations that treat change management, the work of helping people and workflows adapt, as an afterthought struggle with adoption. The guide says the struggle is especially likely when scientists see AI as adding work rather than removing it.

Read against the guide, the manager's problem lies in routines that stayed the same when the tool arrived. The remedy is to plan how the people and their workflows change together with the technology.